A person who belongs to a group only by way of a subgroup will not sync to Claude Enterprise as a member of the outer group, because only direct members sync and nested identity provider (IdP) groups are unsupported. This affects access to products such as Claude Cowork, since role-based access controls (RBAC) point at groups and not at individual users. For the same reason, the groups should already exist in the IdP when an admin starts setting up RBAC.